**Does a dry run of shared review rules cost anything?**

Elena owns the tooling budget. An engineer asks to trial company-wide review rules and assures her it is free because nothing is enforced yet. The draft matches `"org:**"`, every file of every repository, and relies on the condition `"claude/code_review = pass"`.

This draft is a Claude Approvals organization policy, the `.claude/approvals.yml` in `claude-config` that applies across a GitHub organization. Its `mode: observe` line makes the **Claude Approvals** check show what the rules would decide without enforcing them, but that doesn't rule out charges. If an organization rule uses Code Review or a custom classifier, runs can be billed in every repository that the rule matches, even in observe mode.

Elena can ask for narrower `paths` during the trial, such as `"org:web-*/src/**"`, or for exclusions like `"!org:sandbox/**"`, so that the rule matches fewer repositories.